With a deadline on Friday, a QA engineer named Sofia doubts she can spare the time to get Claude Code running. She expects to lose half a day to installation and configuration, so she asks a teammate whether the effort is worth it.

The setup is much smaller than she fears, and it depends on what she already has. If Sofia has Claude Desktop, there is nothing to install: she signs in and opens the "Code" tab. If she works in a terminal, installing Claude Code there takes roughly two minutes.

After that, one command is sufficient to begin working:

```
/init
```

She runs `/init` once. It generates a `CLAUDE.md` file from the repository, which keeps Claude from re-asking about the project's conventions, and she can then hand Claude Code her first task.